An analytics agent written by Kofi should be able to query a database only while the connection is up. He wants the query tool to appear when the database connects and vanish when it drops, all within one conversation.

The Anthropic Go SDK's tool runner handles this with `AddTools`, `AddToolParams`, `RemoveTools` and `RemoveToolsByNames`. All four depend on the `inline-tools-2026-09-15` beta, and the runner does not add that beta by itself. Kofi lists it in `Betas` and makes the changes inside the message loop. Here `db` is his own connection object:

```go
runner := client.Beta.Messages.NewToolRunner([]anthropic.BetaTool{readFileTool}, anthropic.BetaToolRunnerParams{
	BetaMessageNewParams: anthropic.BetaMessageNewParams{
		// ...
		Betas: []anthropic.AnthropicBeta{anthropic.AnthropicBetaInlineTools2026_09_15},
	},
})

for message, err := range runner.All(ctx) {
	// ...
	if db.JustConnected() {
		runner.AddTools(dbQueryTool)
	}
	if db.JustDisconnected() {
		runner.RemoveTools(dbQueryTool)
		// or, by name: runner.RemoveToolsByNames("db_query")
	}
}
```

`RemoveTools` takes the tool value, while `RemoveToolsByNames` takes its name as a string.